Andrei's Python daemon monitors factory sensors through a Model Context Protocol (MCP) server. He has a `private_key.pem` file and no shared secret, and he was about to write his own token-signing code.

The MCP Python SDK already signs JWT assertions, the format that the OAuth Client Credentials extension recommends for unattended clients. `SignedJWTParameters` describes the assertion, and its `create_assertion_provider()` result goes to `PrivateKeyJWTOAuthProvider`:

```python
from pathlib import Path
from mcp.client.auth.extensions.client_credentials import (
    PrivateKeyJWTOAuthProvider,
    SignedJWTParameters,
)

jwt_params = SignedJWTParameters(
    issuer="my-service",
    subject="my-service",
    signing_key=Path("private_key.pem").read_text(),
    signing_algorithm="RS256",
    lifetime_seconds=300,
)

provider = PrivateKeyJWTOAuthProvider(
    server_url="https://mcp.example.com/mcp",
    storage=InMemoryTokenStorage(),
    client_id="my-service",
    assertion_provider=jwt_params.create_assertion_provider(),
    scope="read write",
    issuer="https://auth.example.com",
)
```

The two `issuer` arguments differ: in `SignedJWTParameters` it is the client ID, while on the provider it pins the authorization server. `InMemoryTokenStorage` is a self-written class with async `get_tokens`, `set_tokens`, `get_client_info` and `set_client_info` methods.